**Worked Example: Applying for Work From Home in Darwinbox Through Claude**

Suppose an employee whose organization uses the Darwinbox HR platform wants to work from home one day and asks Claude to apply for it. The employee uses Darwinbox's MCP server, the connection listed in the Claude marketplace that gives Claude tools for acting in Darwinbox.

**Is the task covered?** Applying for WFH (work from home) is among the employee tasks that the listing names, along with checking balances, applying for leave, regularizing attendance, raising helpdesk tickets and pulling payslips. The listed tools include `darwinbox_apply_work_from_home`.

**Is the tool available to this employee?** That depends on the organization. The listing says the available tools are set by the modules and the tool visibility configuration that the organization has enabled for the user.

**What happens before filing?** An application is a write action, and write actions use a review-then-submit flow. Claude shows the employee the details of the request and asks for confirmation before anything is filed in Darwinbox.

The work-from-home tool sits among other leave, attendance and shift tools in the listing:

- `darwinbox_apply_leave_encashment`
- `darwinbox_apply_optional_holiday`
- `darwinbox_apply_short_leave`
- `darwinbox_apply_outduty`
- `darwinbox_apply_shift_change`
- `darwinbox_apply_shift_change_regularize`
- `darwinbox_apply_shift_swap`
- `darwinbox_apply_weeklyoff_change`
- `darwinbox_apply_assign_shift_weeklyoff`

Had the employee asked for a short leave or a shift swap instead, the same two conditions would apply: availability would depend on what the organization had enabled for that person, and Claude would request confirmation before filing.